On Wednesday, a property manager's maintenance-triage agent works out that "the back unit" at one address means apartment 4B. On Thursday it asks again. The developer files a bug, but this is the default in Claude Managed Agents: a session can't see what the agent learned in earlier sessions.

A memory store (public beta) changes that. It is a workspace-scoped collection of small text documents that persists across sessions. The developer creates one with the Python SDK and attaches it whenever a session is created:

```python
store = client.beta.memory_stores.create(
    name="Building Notes",
    description="Nicknames for units and recurring repair issues per address.",
)
session = client.beta.sessions.create(
    agent=agent.id,
    environment_id=environment.id,
    resources=[{"type": "memory_store", "memory_store_id": store.id}],
)
```

What the agent writes there is available to later sessions that mount the store. For that same reason, credentials, API keys and tokens never belong in it.